`check_guardrails`, in `merchant_agent/changes.py`, enforces limits on changes for the merchant agent in anthropics/commerce-agents. It runs twice: when a change is staged (in `ChangeLedger.stage`, or the equivalent in your backend), and again in `check_apply_change` (`merchant_agent/gates.py`) under the config in force at apply time. The limits live in `merchant_agent/config.py`, and their defaults are demonstration values:

```
max_items_per_change
max_price_delta_pct
max_promotion_discount_pct
max_restock_quantity
max_campaign_budget
max_listing_field_chars
```